RAINN's Signal integration looks different from each end. A survivor finds RAINN (the Rape, Abuse & Incest National Network) on Signal the same way they would find anyone else on the app and sends a message. Support specialists receive it in the console they already use, without being logged into Signal or switching tools. CTO William Bondurant said the channel is end-to-end encrypted, with no survivor PII (personally identifiable information) retained in RAINN's system.